**Certificate renewal with no restart and no API calls**

No Deployment restart follows automatic certificate renewal on a Helm-deployed Claude Platform MCP tunnel, a research preview feature, because the proxy picks up the new certificate from its mounted Secret on its own. Renewal also does not call any API. The CA that signs the replacement is the one already held in the Secret, and the chart-granted Kubernetes RBAC is sufficient access. This describes installations with programmatic access (Workload Identity Federation), where the component responsible is the chart's cert-renew CronJob running `setup renew-cert`.